**Troubleshooting: a Claude prompt passed testing but fails in production**

**Symptom.** A prompt in an application built on the Claude API looked solid when the developer tried it. After deployment, users report responses that are wrong or unusable.

**What is happening.** Users interact with a deployed prompt in ways that its author never anticipated. Production brings the full variety of real-world inputs, and a prompt that held up under limited testing can break down quickly when it meets them.

**Likely cause.** Check how the prompt was tested before release. If it was run one time and declared good enough, it shipped with a significant risk of failing on unexpected inputs. Testing once, or only a few times, is a common trap for engineers, and it happens even on serious applications. Developers tend to underestimate how many edge cases (unusual inputs and situations) real users will encounter.

**Fix.** Move to an evaluation-first approach, in which the prompt goes through an evaluation pipeline of automated tests. The pipeline produces objective metrics on the prompt's performance across a broader range of test cases than a few manual trials cover. Prompt evaluation offers three checks that apply to this failure:

1. Test Claude's outputs against expected answers to see where the prompt falls short.
2. Review the outputs for errors.
3. Compare the current prompt with a revised version of it before deploying the revision.

**What to avoid.** Editing the prompt, trying it on the one input that a user reported and redeploying repeats the limited testing that let the failure through. The revised prompt belongs in the pipeline too, where it is scored across the wider set of test cases.